Three times in a row, Farid has run `/login`, signed in successfully, and watched Claude Code fail again with `Your apiKeyHelper script is failing`. He maintains mobile apps and didn't write the script himself.

Signing in again can't solve this. The `apiKeyHelper` setting names a command that supplies the API key, and that command's output takes precedence over a saved login for as long as the setting is present. The repair has to happen on the helper's side.

Farid should take the command configured in `apiKeyHelper` and run it directly in his shell to reproduce the failure. If it reports an expired session, he re-authenticates with the credential provider, for example by signing in to the company's SSO or secrets vault again.